Lucía pays for Claude Code with an API key. She often steps away from her main conversation for twenty minutes to test a mobile build, and she wants its cached prompt to last through those breaks. The subagents that Claude delegates tasks to finish quickly, so she has no wish to lengthen their cache.

Two settings added in Claude Code 2.1.243 (August 25, 2026) separate these cases: `promptCacheTtl` and `subagentPromptCacheTtl`. TTL means time to live, or how long the prompt cache is kept. The pair lets API-key and cloud-provider users keep a 1-hour prompt cache on the main conversation while subagents stay at 5 minutes. Lucía uses `promptCacheTtl` for the hour on her main conversation and `subagentPromptCacheTtl` for the subagents' 5 minutes. A colleague who signs in through a cloud provider can do the same.